**`allowManagedModsOnly`**

In Claude Code, `allowManagedModsOnly` is an option on a built-in plugin, set under `pluginConfigs` in managed settings. It stops every installed mod that doesn't count as the organization's from running its hooks. A plugin that contains a mod can still install. Preventing the install is the job of the marketplace policy keys, such as `strictKnownMarketplaces` and `blockedMarketplaces`.